**Retrospective: deleting our hand-written tool loop from a greenhouse assistant**

For months our Python greenhouse assistant carried its own loop. It caught each tool call from Claude, ran the function, packaged the tool result, and kept the conversation history in order. That is the work any developer does by hand without the tool runner, a beta feature of Anthropic's SDKs that takes over the agentic loop (the repeated cycle of request, tool call and result), error wrapping, and type safety.

The rewrite took two steps. We defined the tool with the Python SDK's helper, `@beta_tool`, and then passed it to the runner for execution:

```python
from anthropic import Anthropic, beta_tool

client = Anthropic()


@beta_tool
def soil_moisture(bed: str) -> str:
    """Report the soil moisture of a planting bed.

    Args:
        bed: Name of the bed, e.g. tomatoes
    """
    return "38 percent"


runner = client.beta.messages.tool_runner(
    model="claude-opus-5-6",
    max_tokens=1024,
    tools=[soil_moisture],
    messages=[{"role": "user", "content": "How dry is the tomato bed?"}],
)
for message in runner:
    print(message)
```

Four responsibilities moved out of our code: running a tool once Claude calls it, driving the request/response cycle, tracking conversation state, and providing type safety and validation. A colleague who builds the TypeScript dashboard noted one gap on that side: tools made with `betaTool()` receive Claude's input without runtime validation.

We left one feature on the old design. Opening the irrigation valves needs the head grower's approval each time, and human-in-the-loop approval is a case for the manual loop, as are custom logging and conditional execution. Reading a moisture value can simply happen whenever Claude asks for it, so that tool went to the runner.